**CI can't publish a plugin version: `cmek_key_disabled`**

*Pipeline does `POST /v1/organizations/plugins/{plugin_id}/versions`. Plugins API, Claude Enterprise. Got `400 cmek_key_disabled`. Bad upload?*

That code is about your organization's customer-managed encryption key, which is currently unavailable. While it stays unavailable, four kinds of Plugins API request return `400` with either `cmek_key_disabled` or `cmek_key_network_blocked`:

- Archive downloads (fetching a version's files)
- Plugin creates
- Version creates, which is what your pipeline attempted
- Served-version changes (switching the version that members receive)

Creating a new plugin instead of a version won't get around it, since plugin creates are on the same list. Restoring the key clears the errors, and you can rerun the pipeline after that. Have the pipeline recognize both codes, and note that these requests can also return `503`.